Three things that code commonly reads from an Agent Skill change when a Claude API integration drops the `skills-2025-10-02` header: its label, its newest version, and its origin. The label moves from `display_title` to `display_name`. The newest-version pointer, previously an epoch-microsecond string in `latest_version`, is now a version ID such as `"skver_01AbCdEfGhIjKlMnOpQrStUv"` in `latest_version_id`. A check for origin that compared `source` to a string has to be rewritten to read `source.type`.